**Bucket registered through the Admin API for Enterprise Frontier Safeguards. Now how do I get the thing that actually creates the AWS resources?**

That piece comes from the Claude Console, even in an API-driven setup. For customer-owned storage on Amazon S3 in Enterprise Frontier Safeguards (beta), the Console produces the setup file and its commands with your values filled in. An Organization Admin does this:

1. Open the Data retention page (`https://platform.claude.com/data-controls/retention`) and select **Organization** at the top.
2. Find the bucket you registered and click **Finish setup** beside it.
3. Stop at **Create in AWS** and take the file and commands.

Run the file to create the bucket, KMS key and IAM roles. Building them some other way is also allowed, provided the resources match the file.